`ANTHROPIC_BASE_URL` is an environment variable that can point Claude Code at another host, such as an LLM gateway or proxy. When that host is anything other than `api.anthropic.com`, Remote Control is blocked, even when you sign in with claude.ai. Before v2.1.196, a custom base URL didn't block Remote Control. To use the feature, unset the variable and restart the session.